Hiro, a freelance video producer, added a memory plugin to Claude five minutes ago on a friend's suggestion. He has a short break between edits and no idea what to type first or what the plugin can do for him.

The plugin is XMemo, which gives Claude a user-owned memory shared with the user's other AI tools, and it includes a skill for this moment called get-started. According to the XMemo listing in the Claude marketplace, the skill is meant to take a new XMemo user from install to a useful first result in under a minute. It is used when the user has just installed or connected XMemo, is new to it, or asks what XMemo can do or how to start. Hiro meets those conditions already, and asking Claude how to start with XMemo is one of the listed occasions.